A logistics company's route-planning agent has a 2048-token limit on its planning model, and nothing has been cut off so far. The developer wants to know whether consultations are nearly filling that limit or leaving plenty of room before trying a lower one. The agent uses the advisor tool (beta, type `advisor_20260301`) on the Claude Messages API, where an executor model consults a stronger advisor model and `max_tokens` on the tool definition caps each call.

The response's usage data answers the question. In `usage.iterations`, find the `advisor_message` entry corresponding to an advisor call and read its `output_tokens`. Comparing that number with the cap shows how near the call came to it. Because the cap applies to every call independently, each entry should be compared with the full 2048. The cap cannot go below 1024.